Dmitri builds a live translation tool for conference organizers and tests his prompts from the terminal with the Anthropic CLI (`ant`). Response time matters to his users, so he wants to state a speed setting on each request and then see the speed reported with the response, instead of guessing from a stopwatch.

The Messages API, which `ant messages create` calls, has a pair of names for this. Version 1.42.0 of the Anthropic CLI, released on 2026-10-15, added the `speed` parameter and the `usage.speed` field to Messages. The parameter `speed` goes on the request, and `usage.speed` is the matching field inside the message's `usage` object. His copy of `ant` must be version 1.42.0 or later, because older releases predate both additions.